# Decision guide: send, omit or null a Claude Tag setting

A write to Slack settings in the beta Claude Tag API involves a choice for each setting: send a value, leave it out, or send null. These questions settle the choice.

**Is the request setting a Slack channel up?** Then the settings form a `BetaClaudeTagSettingsCreate` object. Leave a setting out and it is not set. Send it as null and it is cleared.

**Is the request changing settings?** Then use `BetaClaudeTagSettingsUpdate`.

- To keep a setting as it is, leave it out.
- To have the setting inherited, send null, which clears it.

**Does the channel or workspace store the setting at present?** `BetaClaudeTagSettingSources` answers this. For each setting, it gives the settings level that the value in `settings` comes from. Read without `include_inherited`, it shows a source naming the channel or workspace itself when that level stores the setting. A setting that the level does not store has null, except for `instructions`, which has an empty list.

**Did the API return error details?** Each error-details object carries an `error_code`. The codes include `claude_tag_writes_not_enabled` (in `BetaClaudeTagWritesNotEnabledErrorDetails`), `claude_tag_credentials_not_enabled`, `api_key_scope_missing`, `organization_level_scoped_api_key_required` and `compliance_configuration_restricted`. Every one of them has its own object, such as `BetaAPIKeyScopeMissingErrorDetails` for `api_key_scope_missing`.